**`limit=7` gave me seven days on Claude Enterprise `usage_report`. On `/analytics/usage` a page holds seven entries in no date order. Bug?**

No, `limit` means something different there. The legacy Claude Enterprise `usage_report` and `cost_report` endpoints return time buckets, oldest first, with empty buckets included and at most the top 100 groups in each, and `limit` counts those buckets. The Usage and Cost Analytics API (beta) returns rows, and `limit` counts rows. The rows cover every combination that has data and are ranked by `order_by`. Each row carries its own `starting_at` and `ending_at`, keeps its dimensions in `group`, and keeps its metrics in `usage` or `cost`, depending on the endpoint. For chronological output, add `order_by=time&order=asc` and page through the results.